**Q: I assumed Anthropic's SDKs exist only for Python and TypeScript and only send messages. Our backend is Go and we want to do some admin work too. Are we stuck?**

No, both assumptions are too narrow. Anthropic publishes client SDKs for eight languages: Python, TypeScript, C#, Go, Java, PHP, Ruby, and Rust, with Rust in beta. Your Go backend therefore has an official client. These SDKs are general-purpose Messages API clients, and their reach extends further. They also cover Claude Managed Agents, which runs agents in Anthropic's managed infrastructure, and most of the Admin API. Note the word "most": Admin API coverage is not complete, so confirm that the administrative operations you need are included in the Go SDK before you plan around them.